**Annotated report template: recording the preserved-thinking self-test**

A migration report for preserved thinking on the Claude API should include both replay responses from `drop_block_probe.py --self-test`. Preserved thinking, found on models including Claude Mythos 5.2 and Claude Opus 5.5, binds each `thinking` block to the `system` prompt, `tools` and messages that preceded it. The Python probe exercises that check under the beta `thinking-binding-controls-2026-08-01`. Fill in the fields below.

**Model id tested:** ______

**Honest replay.** The probe first mints a thinking block from a conversation of one turn, then sends it back unchanged as the second turn.
- Pass: `input_transformations: []`
- Observed: ______
- If a drop appears here, stop. The probe sent no edit, so something along its path changed the history, such as a proxy, an SDK middleware or a serializer. Enter that as finding number one.

**Edited replay.** The probe sends the same block after altering the first user message.
- Pass: exactly one `{"type": "thinking_dropped", ...}` entry with `reason: "prefix_binding_mismatch"`. On the Claude API, also note the diagnosis header naming `pattern=first_message_rewritten`.
- Observed: ______
- If nothing was dropped, stop. The check is not being applied to this request, and any break count gathered afterward would be meaningless.

**Verdict:** proceed only when both rows pass.

The two stop conditions point in opposite directions. A silent edited replay says the check is absent, while a drop on the untouched replay says the check is working and has already caught an edit in transit. Write down which one occurred, since they send the investigation to different places.